**Q: If Claude Code's sec-default mod can't read policy, I'd guess it locks down every environment variable instead of opening them up. Is that how it works? And does `allowModsToOverrideDenyRules` change anything?**

Your guess is right. sec-default reads policy with this call and fails closed, so an unreadable policy counts as a policy in force:

```ts
$.settings.read({ source: "policy" })
```

With no policy to read, every environment variable counts as pinned at the `env.set` event, which means a plugin in the `user` tier (one a person installed) is refused when it sets or unsets any variable. The `allowModsToOverrideDenyRules` option changes nothing here, because it does not unpin variables.